Amara's team makes a newsletter tool, and she is writing an MCP App for it, meaning an interactive interface shown in a Claude conversation. The app calls the team's API, pulls images from a CDN, and embeds a hosted editor. She needs one allowlist covering all three, because Claude blocks external origins by default.

The allowlist is `_meta.ui.csp`, set on the content item her `resources/read` handler returns for the `ui://` resource. This `_meta` object declares one origin of each kind:

```json
{
  "_meta": {
    "ui": {
      "csp": {
        "connectDomains": ["https://api.example.com"],
        "resourceDomains": ["https://cdn.example.com"],
        "frameDomains": ["https://editor.example.com"]
      }
    }
  }
}
```

Amara swaps in her own hosts: the API under `connectDomains`, the CDN under `resourceDomains`, and the editor under `frameDomains`. Claude also has to allow the `frameDomains` origins for her connector before the editor can be embedded.